**Q: I'd like to work through the Claude Managed Agents cookbooks, but I don't want to spend an afternoon provisioning a database and collecting credentials first. Where do the notebooks get their data?**

They read it from the `managed_agents/example_data/` directory in Anthropic's claude-cookbooks GitHub repository. Claude Managed Agents is Anthropic's hosted runtime for stateful, tool-using agents, and this directory holds the small, self-contained inputs that its cookbook notebooks use. Everything in it is checked in. According to the directory's `OVERVIEW.md`, that lets you run the cookbook end to end without standing up a database, signing up for an API, or wiring any credentials beyond your `ANTHROPIC_API_KEY`.